**A "Not imported:" chat after importing from Claude for Government Web**

A member who imports from Claude for Government Web on Claude Desktop 4.29.0 or later may find a chat labeled "Not imported:" that says to contact their administrator. It means a chat or project was too large and was skipped. Before release 2026.11.10.1, such an item failed the entire import. An administrator can see how many items were skipped for size in the Compliance API: the `user.web_data_export_completed` activity reports the number in `left_out_conversations_and_projects_too_large`.